**Q: On the command line I load my plugin with `claude --plugin-dir`. I'm moving to the Agent SDK now. What's the counterpart there?**

Use the Agent SDK's `plugins` option, which is the equivalent of `--plugin-dir`. In Claude Code, that flag loads a plugin for one session only, without installing it, from a directory, a `.zip` archive, or a folder of plugins:

```bash
claude --plugin-dir ./my-plugin
```

Plugin authors use the flag to test a plugin before publishing it. When your session is started from the Agent SDK instead of the `claude` command, the `plugins` option fills the role of that flag.